An engineering manager at an insurer fears that any step down from the most capable setup will produce wrong claim decisions. A measured example on the Claude API shows how far quality can hold. In the Claude Cookbook cost optimization guide (August 9, 2026), an agent adjudicated ten insurance claims under several combinations of model and `effort`, the setting that scales thinking and tool-use tokens. Each combination ran twice.

The guide's Opus model scored 10/10 in both trials at high, medium and low effort. Its Sonnet model also scored 10/10 in both trials at high and medium effort. The first slip came at Sonnet with low effort: 9/10 in one trial (missing CLM-010) and 8/10 in the other (missing CLM-008 and CLM-009). These results describe that ten-claim eval, so the manager's team runs the same sweep on its own cases to find where its pass rate drops.